**Q: If the message Claude sends to my other session includes an `@` file mention, the file gets attached like in a normal prompt, doesn't it?**

It doesn't. A cross-session message in Claude Code reaches the other session as plain text. When it mentions a file or an MCP (Model Context Protocol) resource with `@`, the receiving Claude sees those characters exactly as written, and Claude Code attaches nothing. That holds whether the message starts a new turn or arrives in the middle of one. The mention can still be useful as a pointer: the receiving Claude is able to open the path with its own tools on the receiving machine, as far as that session's permissions allow.